When a call to a wrapped MCP tool fails on the server, the failure is passed on to the agent. In Claude Managed Agents (beta), a wrapped tool is an MCP server tool declared as a custom tool and served by a self-hosted sandbox worker acting as MCP client. Once the server reports the tool error, that worker gives the model something to respond to by posting an error tool result.